The Workspaces page of the Claude Console, at `platform.claude.com/settings/workspaces`, is the starting point for a new Claude Platform workspace. Clicking **Create workspace** there opens `platform.claude.com/settings/workspaces/new`. On that page, enter a name for the workspace and select a color for visual identification, then click **Create workspace** to finalize. Only organization admins can create workspaces.